How firm should a payment reminder be, and how should it sound? Anthropic's Small Business plugin treats these as two distinct questions and holds that neither can be ignored. Firmness comes from the customer's record of past payments, while sound comes from the voice profile. In the plugin's invoice-chase skill, the file that settles the firmness question is `tone-matching.md`.